**Troubleshooting: SSO login problems in Claude and Claude Console**

These entries apply to Claude Team plans, Enterprise plans and Console organizations that use single sign-on (SSO) through an Identity Provider (IdP).

**A user can no longer log in with email.** This is expected when SSO is required, because "Continue with SSO" is then the option users must take. Organizations that have not required SSO let users pick between "Continue with SSO" and "Continue with email."

**Some users were shut out after SSO was enforced.** Check the IdP. People who are not correctly assigned to the Anthropic app there may be unable to log in once enforcement is on.

**A Console user lands on claude.ai.** Ask whether the user started the login from the IdP, which is called IdP-initiated login. It is not currently supported for Console organizations that share SSO settings with a Team or Enterprise plan organization, and it redirects to claude.ai. If your IdP allows bookmarks, create one called "Claude Console" that links to platform.claude.com/login?sso=true. It sends users to Console for SP-initiated login, where sign-in starts at the service provider.

**Nobody can sign in, including the Owners.** Look at the expiry date of the SAML certificate or the OpenID Connect client secret. With Require SSO turned on, an already expired credential blocks everyone, since every sign-in option routes through SSO, and no one can get in to update it. Contact Support from an Owner's or Primary Owner's email address to regain access so that an Owner can update the credential. Noting the expiry date in the IdP and rotating early prevents this lockout.